A newly promoted associate general counsel set up her litigation assistant in a hurry and accepted several suggested settings without much thought. Weeks later she wonders whether those early answers are now fixed, and how she would notice if one of them was shaping a draft badly.

She is using the Litigation Counsel Plugin (litigation-legal) from Anthropic's claude-for-legal repository. Her answers live in the practice profile, the file that records house risk calibration, dispute landscape and house style:

```
~/.claude/plugins/config/claude-for-legal/litigation-legal/CLAUDE.md
```

According to the plugin's README, this profile "isn't static" and improves as the plugin is used. The mechanism is feedback from the skills, the plugin's individual workflows such as matter intake or portfolio status. A skill tells her when an output used a default that she should tune, so she learns which parts of the profile need her own position.